**Q: When someone declines on the Claude Platform OAuth approval page, will my callback still receive `iss`, or is that only on success? And is it part of plain OAuth 2.0?**

You'll receive it either way, because `iss` is on every redirect to your app. An error redirect carries `error`, `error_description`, `state`, and `iss` as query parameters on your redirect URI. The parameter comes from a separate standard, RFC 9207 (authorization server issuer identification).

Plain OAuth 2.0, RFC 6749, covers the authorization code flow, the token endpoint, and error responses. A decline arrives as `access_denied`, a standard RFC 6749 error. The one redirect error outside that RFC is `user_profile_already_linked`. All of this is part of a Beta Service whose behavior can change.